**I'm writing my first gate for a Claude Code plugin. Which JSON fields give me the suite-wide numbers, so I don't have to loop over every case?**

Use the `aggregates` object in the `claude plugin eval` JSON result:

- `aggregates.overallScore` holds the mean case score for the whole suite.
- `aggregates.casesPassed` counts cases scoring at or above `--threshold`, which defaults to `1.0`.
- `aggregates.casesTotal` is the total number of cases.
- `aggregates.meanDelta` is the mean `Δ` across cases, under the two-arm mode.

Two-arm mode means cases run both with the plugin and without it, and `Δ` is the with-plugin score minus the without-plugin score. Check `partial` too, because partial results should stay out of trend charts.